**Am I right that the `/summarize` command in the research-agent demo also judges how trustworthy its sources were?**

Yes. The last of the six parts that the `/summarize` slash command requires is a Source Quality Assessment. In the research-agent demo of Anthropic's anthropics/claude-agent-sdk-demos repository, the command file spells it out like this:

```
### 6. Source Quality Assessment
- Most reliable sources found
- Any questionable sources to note
- Overall confidence level
```

Claude is therefore asked to name the sources it found most reliable, flag any questionable ones, and state an overall confidence level. The command gives no scale or format for that confidence level; it only asks that one be stated.